What a plant pays its current source is the single number a competing supplier most wants, so unit prices, PO numbers and totals drawn from purchase-order history must stay out of anything sent outside. Names are restricted too: only the addressee may be named among customers, and a supplier package may mention no other supplier. A target price is likewise barred from a supplier package. Finding any of these in the sendable block causes rejection under the outbound document check in Anthropic's Claude for Manufacturing plugin.